A wholesale ordering platform receives supplier catalogs in many shapes: spreadsheets, data feeds, product photos, and notes. Its developer has been writing a converter that turns everything into CSV before Claude analyzes it.

Much of that conversion can be skipped with the Claude API's code execution tool, which runs code in a sandboxed container. Its Python environment can process various file types uploaded through the Files API. These include CSV, Excel (.xlsx and .xls), JSON, and XML. Images in JPEG, PNG, GIF, and WebP are covered too, along with text files such as .txt, .md, and .py.

The developer uploads a catalog in its original format, for example with `client.files.upload(file=Path("catalog.xlsx"))` in the Python SDK. The user message then references the returned ID in a `container_upload` content block, and the request includes the code execution tool.